**Rollout checklist: conditions attached to four Claude Code 2.1.281 features**

Claude Code 2.1.281 was released on September 23, 2026. An administrator announcing its features should check the condition that came with each one.

- [ ] **Bedrock guardrail on the Claude apps gateway.** The key `guardrail: {id, version}` was added for Bedrock upstreams, the gateway's routes to Amazon Bedrock. It applied the named Amazon Bedrock guardrail to every request sent through them. Condition: set it on all Bedrock upstreams or on none. A gateway with three such upstreams needs the key on all three.

- [ ] **Hiding attribution.** Writing `"attribution": false` in `settings.json` hid all commit and PR attribution. Condition: an older CLI version skips a settings file that contains it. If a file is read by several versions, leave it in the object form.

- [ ] **Fast mode in cloud sessions.** Claude Code on the web gained a Fast mode switch in the composer's model menu. Conditions: the user's plan had to include fast mode, and the selected model had to support it. Otherwise the switch was not shown.

- [ ] **AGENTS.md support.** Here the release widened coverage. Support began to work on Amazon Bedrock, Google Vertex AI, Microsoft Foundry and LLM gateways, and in sessions with telemetry disabled. Condition: users on those setups need the update, which they can confirm with `claude --version`.